**Q: My config has `disableArtifact`. Is that still the right way to control artifacts in Claude Code? I was going to set it to `false` to make sure they're on.**

`disableArtifact` is deprecated, and `enableArtifact` replaces it. Both concern the Artifact tool, which publishes session output as a private web page on claude.ai. To turn the tool off now, use the newer key:

```json
{
  "enableArtifact": false
}
```

Claude Code still honors `disableArtifact: true` and treats it as equivalent to `enableArtifact: false`, so existing files that disable the tool keep working. Your plan won't do anything, though, because `disableArtifact: false` is ignored. To leave the Artifact tool on, remove the `disableArtifact` key from the file.